A manufacturing consultant is rolling out the Claude for Manufacturing plugin at a client's plant. She wants to check the connection instructions that staff will see, whichever part of the plugin they happen to ask, and she needs to know where the wording lives.

It lives in `reference/known-systems.md`, a reference file of the plugin's `custom-connector` skill. A table there holds the setup steps for the four supported connectors: Microsoft 365, Oracle NetSuite, Infor M3 and Autodesk Fusion. The file tells the skills `onboarding`, `custom-connector`, `design-space-explore` and `rfq-to-quote`, along with any answer to "which systems can you reach", to quote the relevant row exactly. A paraphrase is not what it asks for. The same text is in the plugin's README, so the consultant can review the four rows in either place and compare them with what staff are shown.